**Which environment ID do I use on the self-hosted Claude Managed Agents Compose stack?**

*Creating a session with `ant` wants an `--environment-id`. I never made an environment. Where am I supposed to get one?*

The Docker Compose stack has one of its own, named `compose-sandbox`. List the environments with the `ant` CLI and filter on that name to extract the ID:

```bash
ENVIRONMENT_ID=$(ant beta:environments list --format raw \
  --transform 'data.#(name=="compose-sandbox").id' --raw-output)
```

Pass `"$ENVIRONMENT_ID"` to `--environment-id` when you run `ant beta:sessions create`. Run the lookup in a terminal where `ANTHROPIC_BASE_URL` is `http://127.0.0.1:8400` and `ANTHROPIC_API_KEY` is your server API key, because without those variables `ant` queries the hosted service.